**Migration note: moving a Claude API workload from Kubernetes identity to Okta**

A workload that authenticates to the Claude API through Workload Identity Federation (WIF) trades a signed identity token, a JSON Web Token (JWT), for a short-lived Anthropic access token. On Kubernetes, AWS and Google Cloud, the platform supplies that identity token inside the runtime, through a projected file or a local metadata endpoint. A team switching to Okta loses that delivery step, because Okta places nothing in the runtime.

**New work: request the JWT.** The workload sends a form-encoded POST to `{OKTA_ISSUER}/v1/token`, where `OKTA_ISSUER` is the issuer URL of the Okta custom authorization server.

| Form field | Value |
|---|---|
| `grant_type` | `client_credentials` |
| `scope` | a granted scope, such as `anthropic.access` |
| `client_assertion_type` | `urn:ietf:params:oauth:client-assertion-type:jwt-bearer` |
| `client_assertion` | an RFC 7523 JWT signed with the Okta app's private key |

Okta answers with JSON, and its `access_token` field holds the identity token.

**New work: hand the JWT to the Anthropic SDK.** Each language has its own name for the receiving option:

- Go: `option.WithFederationTokenProvider()`
- Java: `IdentityTokenConfig`
- Rust: `.identity_token()`
- C#: `IdentityTokenProvider`
- PHP: `identityProvider`
- TypeScript: `identityTokenProvider`
- Python: `identity_token_provider`

**New work: keep the CLI's token file current.** Shell scripts that use the `ant` CLI take the identity token from the file that `ANTHROPIC_IDENTITY_TOKEN_FILE` names. The CLI reads that file again for every exchange. With Okta, the workload has to write the file itself, so a long-running shell needs a timer that fetches a new Okta token and replaces the contents.